`claude-{name}-{major}[-{minor}]` is the pattern for Claude API model IDs that arrived with the Claude 4.6 generation. It has no date segment. The square brackets mark the minor version as a part that only some IDs contain. `claude-opus-4-7` includes it, with major version `4` and minor version `7`. Major-version releases drop it, which is why Claude Opus 5 is `claude-opus-5` and Claude Sonnet 5 is `claude-sonnet-5`.